Printing what Claude wrote from a PHP script means going through the reply block by block. After `$client->messages->create()` returns `$message`, a `foreach` over `$message->content` visits every content block, and a class check decides whether `$block->text` gets echoed with `PHP_EOL` after it. The Anthropic PHP SDK class used in this check is `TextBlock`, imported with `use Anthropic\Messages\TextBlock;`.

```php
foreach ($message->content as $block) {
    if ($block instanceof TextBlock) {
        echo $block->text . PHP_EOL;
    }
}
```